AI Fluency for students is a Claude Academy course that covers career uses of AI alongside academic ones. Learners are taught to use AI for career exploration, for improving a CV or resume, and for interview practice, while maintaining their authentic voice in each of these activities.